# Decision guide: can you add a connector with `claude mcp add --web`?

A connector, in this guide, is a remote MCP server added to a claude.ai account. The claude.com changelog announced on Dec 3, 2026, under the heading "Add connectors from your terminal", that paid plans can add one directly from the Claude Code terminal. The questions below show whether the command applies to you and what to expect from it.

**Are you signed in with claude.ai?** The `--web` option is offered to people who are signed in with claude.ai, and only in eligible setups.

**Which plan are you on?** Five plans have the option.

| Plan | `--web` option | Rule on servers |
|---|---|---|
| Pro, Max, Ultra | Available in eligible setups | The changelog states none |
| Team, Enterprise | Available in eligible setups | You connect servers your organization has added, and Owners can add others |

**Has your organization added the server?** This question matters on Team and Enterprise plans. If the server is among those that the organization has added, you can connect it. If it is not, adding other servers is something that Owners can do.

**What happens after the command runs?** Expect a final step outside the terminal. In the usual case Claude Code brings up claude.ai in your browser, or else it prints a link. Either way, claude.ai is where you finish adding the connector.